A site reliability engineer inheriting a fork of an autonomous coding agent wants to know which outages stop a build and which ones it survives. Her fork comes from anthropics/riv2025-long-horizon-coding-agent-demo, Anthropic's Long-Horizon Coding Agent Demo, built for AWS re:Invent 2025 and now archived. The demo runs an agent in an AWS container that builds full-stack apps from GitHub issues.

Its onboarding guide says most AWS and GitHub operations use try/except with fallback behavior, and it gives two contrasting cases. If CloudWatch metrics fail, the container continues. If the GitHub token fetch fails, the container exits with an error. `GITHUB_TOKEN` is a required secret that is fetched from AWS Secrets Manager at runtime. For her runbook, a metrics failure alone does not stop the container, while a failed token fetch does.